An NDA negotiation has ended, and the attorney handling it wants it off her active list without losing the record, in case a question about conflicts comes up later. The `close` subcommand in the commercial-legal plugin of Anthropic's claude-for-legal repository handles this:

```
/commercial-legal:matter-workspace close vendor-xyz-nda
```

The `matter-workspace` skill tells Claude to move the folder from `matters/<slug>/` to `matters/_archived/<slug>/` and to log the close date in `history.md`, the matter's dated log. Both paths sit under `~/.claude/plugins/config/claude-for-legal/commercial-legal/`. Closing never deletes anything. Archiving is not deletion, so closed matters remain readable for retention and conflicts purposes, though they are no longer active.